The repository's own review rules in REVIEW.md of anthropics/anthropic-sdk-python cover new public methods on `Messages` or `AsyncMessages` in this file:

```
src/anthropic/resources/beta/messages/messages.py
```

Such a method is reported as Important if either of these platform files does not assign it:

```
src/anthropic/_cloud_clients/bedrock/_beta_messages.py
src/anthropic/_cloud_clients/vertex/_beta_messages.py
```

An endpoint that the platform does not serve may be left off, so the omission is acceptable in that case.